**Q: A couple of our developers say they could make new API keys last week and now can't. Is there a way to check whether an org setting changed?**

Yes. Query the Claude API's `GET /v1/compliance/activities` and go through the `ClaudeOrganizationSettingsUpdated` activities. Inside an activity's `updates` array, an entry with `type` `api_key_creation_enabled` records a change to the organization setting that allows members to create new API keys. Compare `previous_value`, the value immediately before the change, with `current_value`, the value immediately after. A switch from allowed to not allowed would read:

```json
{
  "type": "api_key_creation_enabled",
  "previous_value": true,
  "current_value": false
}
```

Either value is an optional boolean, so it may be absent or null.